A freelance developer named Tunde has video sessions working in a client's browser-based fitness class app. The instructors now want typed messages too, and he is unsure which object the message functions belong to and when he should ask for it.

In the Zoom Video SDK for Web, chat operations belong to a separate object called the chat client. The chat guide in the partner-built Zoom plugin for Claude gets it from the main `client`, and does so after joining the session:

```javascript
// Get chat client after joining session
const chatClient = client.getChatClient();
```

Tunde places this line after his join step. From then on, `chatClient` is the object he uses for calls such as `sendToAll`, `send`, `getHistory` and `getPrivilege`.